**AWS KMS key policy: three things CMEK verification depends on**

The key policy decides whether an AWS KMS key passes Anthropic's verification as a customer-managed encryption key (CMEK). First, Anthropic's role must get its access in that policy, since access granted through IAM doesn't pass. Second, the `org_uuid` condition must list your Anthropic organization ID, written as the UUID without the `org_` prefix. Third, a `compartment_uuid` condition must list the compartment ID of each workspace the key is attached to.